**Explaining our MCP tunnel to a new teammate. What's the one-paragraph security summary?**

We're on Claude Enterprise, and I'd like to get the description right before onboarding her.

**Answer:** An MCP tunnel secures traffic between Anthropic and the tunnel stack, the components you deploy in your own network. Three layers do the work. The tunnel client opens an outbound TLS connection and authenticates it with a connect token, so clients lacking a valid token can't receive your requests. Through that tunnel runs a TLS session from Anthropic to your proxy, which keeps systems in between from reading or altering MCP payloads. Last, OAuth sign-in on every MCP server blocks unauthorized tool use by traffic that gets as far as the server. Tell her too that impersonation and several other threats remain despite these layers.